Organization webhook endpoints in the Claude API are webhook endpoints that belong to an organization rather than to one of its workspaces. They are in beta, and they are not available to organizations with HIPAA readiness enabled. For other organizations, listing them with `GET /v1/organizations/webhooks` requires the header `anthropic-beta: webhooks-2026-10-07`, and the call returns `404` until Anthropic has turned the feature on for that organization.